A Claude user who wants the usage limit to last longer has two options, and they don't have the same side effects. Moving down to a less capable model affects capability as well as cost. The other option touches cost and leaves the current model's reasoning and judgment as they were. That option is a lower effort level, the control for how hard the model works, and Anthropic recommends trying it before changing models.